Three weeks after setting up custom instructions for writing up farm equipment repairs, a mechanic notices two problems. Some days Claude does not use them at all, and when it does, the write-ups differ in layout from one job to the next. Anthropic's guide to creating Skills, dated November 19, 2025, advises monitoring how a skill performs in real-world usage and iterating, and it pairs each symptom with a fix in the SKILL.md file that defines the skill.

If triggering is inconsistent, refine the description, the field that determines when the skill activates. If outputs vary unexpectedly, clarify the instructions, which say how to execute the task. The mechanic has both symptoms, so both parts need edits. The guide compares this to prompts: "the best skills evolve through practical application."